**Q: Which key covers last year's chats and sessions now that we've enabled CMEK with Anthropic?**

Anthropic's key still covers them. Customer-managed encryption keys (CMEK) apply going forward only: your key protects data written after it takes effect. Prior chats, files, and sessions are not re-encrypted, and they stay under Anthropic's key. The dividing line is the moment your key takes effect, which is not always the moment you attach it. On Claude Platform and Claude Platform on AWS, a workspace already in use can wait up to a day for that, and data written during the wait also stays under Anthropic's key.